**What is the Razorpay plugin for Claude meant to do?**

Razorpay's listing in the Claude marketplace on claude.com carries the tagline "Turn Claude into your Razorpay Dashboard Assistant." Its stated purpose is to let merchants access their Razorpay merchant data directly from Claude. A merchant asks for what they need in natural conversation and stays inside the AI workflow while doing so. The data in reach includes payments, orders, refunds and settlements, along with QR code transactions, payment links and payout history. The listing page has an "Add to Claude" link for adding the plugin.